**Adding feedback that no connected tool holds**

Some feedback never passes through a support tool that is connected to Claude. A CSV export of survey responses, PDF transcripts of user interviews, feedback forms and research notes are typical cases. These files can still be part of an analysis in the Claude app if they are uploaded to the chat. There are two ways to do it: drag the files and drop them into the chat box area, or click the (+) button in the chat bar and browse to them.